Every month Gareth, who handles communications for a regional museum, writes one long article about a new exhibit. He then spends two afternoons rewriting it by hand: once for the members' newsletter, again for social posts, and once more for a note to local teachers.

Claude can take over that reshaping. It can transform one piece of content into multiple formats, each adapted for a different platform and audience. Gareth gives Claude the article, names the places where it will appear, and describes who reads each one. A request might say, "Turn this exhibit article into a newsletter blurb for members, a short social post, and a note for teachers." Claude Academy lists this task as "Adapt content across platforms" under "Try a task" on its Claude page.